Claude Managed Agents includes a feature set that Anthropic calls trusted governance. It gives agents access to real systems and comes with three built-in elements: scoped permissions, identity management and execution tracing. Anthropic listed trusted governance in its April 8, 2026 announcement as one of four main components of Managed Agents, next to production-grade agents, long-running sessions and multi-agent coordination.